**Q: We renamed our live Linked billing app and Anthropic hasn't approved it yet. Are paying customers cut off in the meantime?**

No. Customers who had already linked their organizations stay linked, and the Claude API requests you bill to them continue to work while approval is pending.

Two limits apply in the Claude Platform OAuth beta until Anthropic approves the change. A customer who unlinks can relink only through someone on the app's **Test users** list, so it's worth warning anyone who might unlink and relink as a troubleshooting step. Also, any change to a spend cap is governed by the caps-while-testing rules during this period.